About 20 attempts is the cut-off for drawing retries individually. Up to that count, separate rows make a retry loop look like a staircase; a longer run becomes one row with the label "N attempts × T s". The rule belongs to the waterfall, the step-by-step panel in the zooms of the time chart defined by `references/charts.md` in Anthropic's claude-tag-oncall plugin.